For $100 a month, a Claude subscriber gets five times the Pro plan's usage, counted both every five hours and every week. Anthropic gave these figures on October 30, 2026, in the same changelog entry that renamed Max 20x to Ultra. The plan that carries this price and this allowance is called Max.